**Which prompt version do I send an in-flight conversation: the one it began on, the latest, or something else?**

Whichever `system` and `tools` its last successful request used. Suppose a conversation on Claude Sonnet 5.5, a model with preserved thinking, began on version A and its most recent successful request carried version B. Its newest thinking was produced after B, so B is what you keep sending. Reverting to A would invalidate that thinking, and the request could then fail the Claude API's prefix check with a 400 error. A newly released version C is for new conversations.

Pinning doesn't exempt the conversation from safety fixes. When a release removes a tool or changes an instruction for safety, append it: a system message with a `tool_removal` block (plus the beta header for your case), or a system message with the instruction.